**Capturing the voice of the first segment**

Voice continuity in a multi-segment talking-avatar video starts with a standalone copy of the first segment's audio. Any plan with two or more segments must produce it, while a video made of one segment has no need to. One way, given as a fallback in the QuickDesign UGC video pipeline, is raw ffmpeg:

```bash
ffmpeg -y -i <seg1.mp4> -vn -acodec libmp3lame -q:a 2 <seg1-audio.mp3>
```

The pipeline's primary route is the QuickDesign CLI's own `extract-audio` command:

```bash
quickdesign video extract-audio <seg1.mp4> -o <seg1-audio.mp3>
```